The Entity Compliance Tracker is a named agent in the `corporate-legal` plugin of Claude for Legal, Anthropic's repository of reference agents, skills and data connectors for legal work. It computes filing deadlines across jurisdictions and entity types, and it runs health audits. The deadlines and audit results are drafts for attorney review, not legal advice. A single command starts it:

```
/corporate-legal:entity-compliance
```